Priya had just unpacked a new MacBook and opened Claude Code in a project folder. One step failed, and inside a longer message she found this line:

```text
git is not installed on this Mac. To install it, run xcode-select --install, then try again.
```

She was puzzled, because a file does exist at `/usr/bin/git`. That file is Apple's stand-in, though, and the developer tools that actually provide git were not installed on her machine. The message means that a step in Claude Code needed git and the stand-in was the git it found. Claude Code does not start the stand-in. It shows this text instead, and the text can appear as part of a longer message, as it did for Priya. The message names the remedy itself: installing the developer tools with `xcode-select --install` and trying again.